**Q: On Claude Enterprise, if I set someone's role to "Custom", they keep the normal User permissions plus whatever I add, right?**

That's not how it works. A member whose role is set to "Custom" has no default permissions at all, so nothing carries over from the built-in User role. Their access is determined entirely by the custom roles assigned to their groups. Custom roles control feature access at the group level, which means the groups a person belongs to, and the custom roles assigned to those groups, decide what that person can do.

Custom roles are available on Claude Enterprise plans only. A Team plan organization works with the built-in roles: User, Admin, Owner and Primary Owner.